An organization's data export currently leaves out the requests used to choose a model for chats in unified Claude, although those requests fall under the same terms as the chats. Three situations extend their retention past the standard 28 days: a safety flag, a legal hold, or a longer period set in the organization's agreement with Anthropic. The requests in question are the ones made by Auto, the model router that Enterprise plan organizations can turn on in beta.